A property-management startup sends tenant maintenance emails to Claude and wants three fields back: unit number, problem category and urgency. The prompt pleads for "JSON only," and the developer has wrapped the parser in cleanup code that trims stray sentences and renames mismatched keys.

Structured outputs is the Claude Platform feature that addresses this. It makes Claude's response follow a JSON schema that the developer gives. A JSON schema is a description of the shape that JSON data should take, such as its field names and types.

In place of describing the format in prose and repairing the reply afterward, the developer writes a schema with the three fields and supplies it through structured outputs. The shape of the response then comes from that schema, which is the shape her ticketing code expects to read.